**The "See how to fix" button**

"See how to fix" is a button that Claude Code on the web added in the Claude Code 2.1.359 release, dated January 5, 2027. It appears when GitHub refuses a new cloud session access to its repository. Selecting the button opens a check of your GitHub access in settings.